**Does the user ID differ between Compliance API endpoints?**

*Chatty question, sorry! I'm linking Claude activity to people in our SIEM, and I worry that I'll need a mapping table because each Compliance API endpoint might label users differently. Do I?*

Not between endpoints. The `user_id` value is a stable, opaque identifier that is consistent across every Compliance API endpoint and activity payload, and it stays the same when a user's email or display name changes.

Make `actor.user_id` your primary key and join it to your identity provider's stable user identifier. Keep `actor.email_address`, joined to directory email, as the fallback for when a stable ID is unavailable.

Read `actor.type` first. Both fields are present when that discriminator is `user_actor`.